The macOS Lifecycle Workflow is a reference document in the Meeting SDK skill of the Zoom plugin, a Claude plugin kept under `partner-built/zoom-plugin` in Anthropic's `knowledge-work-plugins` GitHub repository. It covers two topics for an app built on the Zoom Meeting SDK for macOS. The first is a core sequence of six steps, running from app startup to process teardown. The second is a list of four failure domains, meaning the areas where such an integration can go wrong.